**I wrote one generic pager that checks `has_more`. Can it drive both my cost report and my project name lookups?**

Not as written, since the two kinds of request end on different signals. Both advance the same way: repeat the request with `page` set to the last response's `next_page`. For the Usage and Cost Analytics API cost report, keep going until `has_more` is `false`. For Get Chat Project Usage and Get Project Usage, the Claude Enterprise Analytics API endpoints that supply project names, keep going until `next_page` is `null`. Make the stop test something you pass into your pager, or skip the hand-written loop, because the SDK and the `ant` CLI can page for you. Cost reports grouped by project are a beta feature of Claude Enterprise organizations with access to project tags.